Seeing `504` errors after long thinking pauses, Ingrid raised the timeout on her company's proxy to a full hour and closed the ticket. The next day, developers reported that their long turns were still failing.

Her setup is Claude Code behind a Claude apps gateway, with an upstream other than `provider: anthropic`. Claude Code ends a stream that has carried only pings for too long and re-sends the request without streaming. Raising only the proxy's timeout doesn't rescue those requests, because they still fail once a reply takes longer than Claude Code's own wait, which is 300 seconds by default. The setting that Ingrid needs to raise is `CLAUDE_STREAM_IDLE_TIMEOUT_MS`, delivered in a gateway policy, with a value that keeps the original stream open through the longest thinking pause.